# Worked example: one Claude plugin on three surfaces

Dana adds a plugin called `notes` from the plugin directory on claude.ai. It contains a skill (`skills/summarize/SKILL.md`), a command (`commands/digest.md`), a remote MCP server using `http` with a fixed URL, and a local MCP server packaged as an `.mcpb` bundle. A local server is a command that the app starts.

**In claude.ai chat on the web.** The skill loads. The `digest` command loads as a skill, which Claude applies when it fits the conversation. The remote server appears under **Connectors** on the plugin's page and starts working once Dana adds or connects it there. Chat ignores the `.mcpb` server, and the plugin's page marks it **Runs in each session** or lists it separately from the other connectors.

**In Cowork, in the desktop app.** The skill loads here too, and Dana runs the command by typing:

```
/notes:digest
```

The remote server loads, and she connects it under **Connectors** on the plugin's page. The local server loads when her Cowork session runs on her computer.

**In Claude Code.** Dana doesn't install anything, because a plugin on her account shows up as a synced plugin when her next session starts. The skill, the command, and both MCP servers all load.

**Going the other way.** Later she installs a second plugin from the command line with `claude plugin install`. That plugin isn't added to her claude.ai account, so chat and Cowork, which read plugins from the account, don't receive it.